**Adding a deferred tool halfway through a conversation**

*I'm fairly new to this. We want to add a lazily loaded tool to an ongoing Claude API conversation, and I've heard that touching the tool list can make earlier reasoning get thrown out. Is that a risk here?*

For a deferred tool it isn't, under one condition. The mechanism you heard about is the preserved-thinking prefix check, which verifies that the conversation preceding a replayed `thinking` block is unchanged. Adding a tool marked `defer_loading: true` passes that check as long as nothing in the conversation has referenced the tool yet. Both parts count: the tool carries `defer_loading: true`, and it is still unreferenced. In that case your earlier thinking blocks keep verifying.